The agent for a food-truck locator needs to look up a truck's current spot in the company's own database. The developer has the lookup query ready and goes searching the SDK for a helper that will execute it when the agent asks.

In the Anthropic Rust SDK's loop that streams Claude Managed Agents (beta) session events over SSE (server-sent events), that helper is `run_custom_tool`, and the developer writes it. It takes the tool's name and the tool's input, a `serde_json::Value`. The loop calls it and sends the returned `String` back as the call's result:

```rust
let run = |id: &str, name: &str, input: &serde_json::Value| {
    let output: String = run_custom_tool(name, input);
    send(UserEvent::user_custom_tool_result(id, output))
};
```

`UserEvent` is an alias for `BetaManagedAgentsEventParams`, and `send` is a closure that posts an event to the session. Inside `run_custom_tool`, the developer checks the name and runs the database lookup.